# Timeline of a multi-segment render in the QuickDesign UGC video pipeline

The QuickDesign skill (quickdesign plugin, anthropics/claude-plugins-community) builds a talking-avatar video from several Seedance 2.0 reference-to-video (R2V) segments in a fixed order.

**First: Segment 1, alone.** It is rendered sequentially with native audio, and `--generate-audio` is on by default.

```bash
quickdesign video generate \
  --provider seedance \
  --reference-image <seg1-ref.png> \
  --aspect-ratio 9:16 --duration <Ns> --resolution 1080p \
  --wait -o <seg1.mp4> \
  -p '<prompt using @Image1 reference syntax>'
```

**Second: the user's verdict.** Claude posts the public URL that the `--wait -o` step printed and calls the `AskUserQuestion` tool. The user can approve ("Looks right — render Segs 2..N", recommended when Segment 1 is clean), choose "Re-render Seg 1", or choose "Cancel the multi-segment plan". Only approval moves the work forward.

**Third: audio extraction.** Any video with more than one segment needs this step; a single-segment video skips it.

```bash
quickdesign video extract-audio <seg1.mp4> -o <seg1-audio.mp3>
```

**Fourth: Segments 2..N, in parallel.** Every call to `quickdesign video generate --provider seedance` must carry `--reference-audio <seg1-audio.mp3>`. Its `--reference-image` is an edited image when the video cuts between angles, or the original image when one reference serves throughout. Each call is a single Seedance API hit. The skill uses no TTS, voice clone or lipsync overlay, because Seedance 2.0 matches the voice natively.

**Last: concatenation.**

```bash
quickdesign video concat <seg1.mp4> <seg2.mp4> <segN.mp4> -o <final.mp4>
```

The segments share 1080×1920, 24fps, H.264 and AAC, so this join only muxes the streams and costs no quality. A segment forced to another resolution changes that: the `concat` filter with re-encode is used instead.